**`could not be checked` in the startup log. Sounds like a network blip? Risk detection is gone from our self-hosted Managed Agents console.**

Treat it as a database privileges problem. Both `could not be checked` and `lacks privileges` mean that the database role your servers use needs privileges on the new risk detection tables.

On Kubernetes, put that role's name in `migrate.grantTo` in your values file, and apply the change.

If you run the migration yourself, follow three steps:

1. Set `CMA_STORE__MIGRATE_GRANT_TO` to the servers' role.
2. Run `cma-server migrate` as the role that owns the tables.
3. Restart the servers.

Keep the two roles straight: the owner of the tables runs the command, and the variable names the role that receives the privileges.